Anthropic may release a Claude model before your copy of the Java SDK has a constant for it, and you can still send requests to it in the meantime. Give the builder the model's name as a string:

```java
import com.anthropic.models.messages.MessageCreateParams;

MessageCreateParams params = MessageCreateParams.builder()
    .model("some-new-model")
    .maxTokens(1024L)
    .addUserMessage("Hello, Claude")
    .build();
```

That `String` overload wraps the name for you, so it is equivalent to writing `.model(Model.of("some-new-model"))` with `com.anthropic.models.messages.Model`. Treat either spelling as a temporary measure while waiting for an Anthropic Java SDK release that includes the model.